Where should a trial setting go while its effect on a Claude API application's wait is still being timed? It belongs behind a flag or inside a test runner for as long as it is merely under measurement. Version control gets similar care: no commit is made and no branch is switched until the user has been asked. Both practices come from the ground rules of the claude-api skill's `/claude-api latency-optimize` workflow.